**Q: Just got access to Claude Mythos 5.2. My instinct is `xhigh` as the baseline. Sensible?**

Start one level lower, at `high`. On Claude Mythos 5.2, and equally on Claude Fable 5.2, most of the gain in capability is already present at `high` effort. Above it, improvements are uneven and depend on the task, so `xhigh` isn't a safe blanket upgrade.

Keep `xhigh` for your hardest long-running coding and agentic work, and only where you've measured a gain. Test in the other direction too: effort controls how many tokens the model spends, so if your evals show that quality holds at `medium` or `low`, step down and take the faster, cheaper responses.